**Which span is the parent: mine, the SDK's or the Claude API's?**

*Trying to picture the hierarchy before I instrument a PHP service with OpenTelemetry. What do I do to get one connected trace?*

Yours is the outermost. To connect Claude API spans to your application's own traces, call the Anthropic PHP SDK from inside one of your own spans. The nesting then has three levels:

1. Your application span, for example `summarize_issues`.
2. Inside it, the SDK span, from the Anthropic PHP SDK's call.
3. Inside that, the API span, from the Claude API.

"Inside" means that your span is active while the SDK call runs. In PHP you start the span, call `$scope = $span->activate();`, make the SDK call, and afterwards call `$scope->detach();` and `$span->end();`.